Some federal opportunities show up somewhere other than SAM.gov, or appear elsewhere before they reach it, because several agencies post outside or ahead of that central system. That is the claim of the opportunity-sources reference in Anthropic's grant-rfp-writer skill, from the Small Business plugin. Its advice is to pick the two or three agencies most relevant to the organization and look directly at their agency-specific portals.